Finding the cost code or other tags on a claude.ai project takes one request per project, since the Compliance API's project list carries no tag data. The response never holds `null` for tags, so Claude Enterprise clients can expect an object. An empty `{}` can come from, among other cases, a project that was deleted or an organization ineligible for tags. Tags that can't be read produce a 503 error for the request. The call to make is Get project details, and the field to read is `tags`.